**A replayed request failed validation, and the probe's JSON shows just an error type and a field path. Bug?**

That is by design. `drop_block_probe.py` replays captured Claude API requests to test preserved thinking, and its `--json` output limits error text because API validation messages can echo request values.

There are two cases. A 400 from the conversation check itself, which verifies that the history before a `thinking` block is unchanged on models such as Claude Fable 5.1, is stored as a reconstruction of its fixed form: block path, fixed clause and first-changed-message diagnostic. The server's own line is never stored. Every other error is cut down to its type and field path. For the complete message, read the terminal, where the full text still prints.